**Q: Where do I see the Claude Approvals result on a PR? I scrolled to the newest comments and found nothing fresh from Claude.**

Look in two places. The first is the **Claude Approvals** check, in the list of checks at the bottom of the pull request's **Conversation** tab on GitHub. The text beside the check's name is called its title, and it gives the approval status, for example **Waiting on human review from any person (1/2)**.

The second is Claude's comment in the conversation, which gives the reasons for the result. You didn't find a new one because Approvals edits the same comment whenever the result changes. The comment stays where it first appeared, so scroll up to that spot to read the current reasons.